`security-analyst` is a component of the Arcjet plugin in the Claude marketplace, where the listing describes it as an Arcjet security analyst. It has four duties: monitoring traffic, investigating threats, managing remote rules and providing security recommendations. To do this work it uses the Arcjet MCP (Model Context Protocol) server, together with the Arcjet CLI, Arcjet's command-line interface.